**Q: My Alpine Linux machine uses musl, and somehow the glibc build of Claude Code landed on it. I figured I'd just run the installer again on top of it. Is that enough?**

Remove the existing installation first. When a musl Linux system has received the glibc binary of Claude Code, the order is:

1. Remove the Claude Code installation.
2. On Alpine Linux, install the packages named in Claude Code's Alpine Linux setup instructions before you reinstall.
3. Run the Claude Code install command, which installs the musl binary.

The second step is specific to Alpine. To confirm that you really are on musl before starting, run `ldd --version 2>&1 | head -1` and look for `musl` in the output; `GNU libc` or `GLIBC` would mean glibc instead.